Farah, an office manager who also administers her company's Claude organization, hears from a colleague that an extra "prove it's you" prompt keeps rejecting him since he replaced his laptop. That prompt is step-up authentication, an additional identity check that confirms a sensitive action, and Anthropic's Compliance API logs its results. A completed check appears in `GET /v1/compliance/activities` as `step_up_authentication_succeeded` and a failed one as `step_up_authentication_failed`. The passkey used for confirming sensitive actions has its own two types: `step_up_credential_enrolled` when a user enrolls one and `step_up_credential_revoked` when one is removed from the account.

Farah puts all four in `activity_types[]` to line up the failures against any passkey changes. The `actor_ids[]` filter narrows results by actor; it currently supports only `user_...` IDs, which she can enumerate with `GET /v1/compliance/organizations/{org_uuid}/users`.